**`ValueError` for unknown computer toolset members (Python)**

`ValueError(f"Unknown or unimplemented member: {name}")` is what a Python dispatcher for Claude Platform's `computer_toolset_20260801` raises when no handler matches the member name. The caller catches it, records an `is_error` result with content `f"Error: {err}"`, and sets a `failed` flag so that the turn's remaining actions are skipped. Below, `block` is a `tool_use` block and `result` is the `tool_result` dictionary being built for it.

```python
def handle_computer_action(name, tool_input):
    match name:
        case "type":
            return f"typed: {tool_input['text']}"
    raise ValueError(f"Unknown or unimplemented member: {name}")

try:
    result["content"] = handle_computer_action(block.name, block.input)
except Exception as err:
    result["content"] = f"Error: {err}"
    result["is_error"] = True
    failed = True
```